**After a failed precondition on a Managed Agents memory, can I pull the new hash out of the error response and retry straight away?**

No, the hash isn't there. In the beta Memories API for Claude Managed Agents, the `memory_precondition_failed_error` (HTTP status 409, returned when a precondition doesn't hold for the memory's current state) leaves out the memory's current state. Its fields are `type` and an optional `message`.

Fetch the memory first:

```
GET /v1/memory_stores/{memory_store_id}/memories/{memory_id}
```

That lets you see its current content and its `content_sha256`. Retry your request once you have looked at those.